In one morning, Claude Code stops three times for Grace, a build engineer: on the company's package registry, on a routine command, and on a single file overwrite she requested. Each call shows `Blocked by auto mode`, and she wonders whether one setting fixes all three.

Auto mode sends tool calls through a classifier instead of routine prompts. Unless the text beneath the call reports a problem with the classifier itself, that line means the classifier judged the call unsafe. The fix follows the need:

- **A destination Claude needs throughout the task**, such as a package registry, an internal domain or a repository host: add it to `autoMode.environment`, which lists trusted infrastructure.
- **A command wanted from now on**: add an `allow` rule.
- **A one-off action she intended**: state that intent in the next message and let Claude retry.